# Renewal risk audits in Claude Cowork

A renewal risk audit looks at every account whose contract renews this quarter and rates how likely it is to be lost. In Claude Cowork, the rating rests on three inputs: product usage, customer sentiment, and executive commitments that are still open. Claude Academy files the audit under its Sales use cases and estimates 15 minutes for it.

The audit is driven by a single prompt:

```
Audit my Q3 renewal book. For every account renewing in the next 90 days, score renewal risk red/yellow/green based on product-usage trend, recent sentiment, and open exec commitments. Explain the signal that drove each score, and publish it as an artifact I can share with leadership.
```

Each part of the wording has a job. The three named inputs are the ones that predict churn, and stating them keeps the score explainable. The request for the signal behind each score means that a red account arrives with its reason attached, which gives the team something to act on. The final clause produces an artifact, a published result that is shared as one link.

Cowork's Sales plugin offers a head start. It helps with prospecting, outreach, deal strategy, call preparation, pipeline management, and personalized messaging. It ships with `/pipeline-review` and other account-health skills that are already structured to score a book of business (the set of accounts a seller or team is responsible for) and flag what is at risk.

The plugin is not a prerequisite. Where an admin manages plugins and has not yet made Sales available, the user skips that step, and the prompt above works without it.